The validate-data skill belongs to the Data Analyst plugin, which Anthropic publishes in its anthropics/knowledge-work-plugins repository on GitHub. A user calls it with a slash command followed by the work to be examined:

```
/validate-data <analysis to review>
```

Once invoked, it reviews the analysis for accuracy, methodology and potential biases ahead of sharing with stakeholders. Its results are a confidence assessment and a set of improvement suggestions.